To run on a timer, a Claude Managed Agents session must know which agent to use and which environment to run in, so neither configuration can be skipped when a scheduled deployment (beta) is created. Vaults, memory stores, GitHub repositories, and files may be added or left out. The timing itself travels alongside this session setup in the `schedule` parameter, which C# and Go developers write as `Schedule`.